### Is archiving the reversible way to retire a Claude Managed Agents session?

*Coming from email, where archive means "hide it, get it back later." Same here?*

No. Both ways of retiring a Managed Agents session are one-way. The SDK offers two calls in its beta namespace:

```
client.beta.sessions.archive(sessionId)
client.beta.sessions.delete(sessionId)
```

Archiving makes the session read-only, and it stays that way because no unarchive operation exists. Deleting removes the session permanently. Neither call works as a temporary shelf. If an agent or script manages sessions for someone, it should archive or delete only when that person explicitly asks. The default after a run is to leave the session where it is.